The Sprites MCP server, offered through the Sprites plugin in the Claude marketplace, includes a group of checkpoint tools whose names all begin with `checkpoint_`. There are four of them:

```
checkpoint_create
checkpoint_get
checkpoint_list
checkpoint_restore
```

They belong to the tool set that lets Claude manage a user's sprites, which the listing defines as hardware-isolated execution environments for arbitrary code, each one a persistent Linux computer.